A subtitle cleanup service asks an agent to fix typos in `episode.txt` and save the file. The developer mounted it with a `mount_path` of `/episode.txt`, yet the text at `/mnt/session/uploads/episode.txt` never changes.

This follows from how Claude Managed Agents (beta) handles inputs. A mounted file is a read-only copy in the session's sandbox, so it cannot be edited in place. To work with a modified version, the agent writes to a new path within the sandbox.

The fix lies in the instruction. Instead of asking for the file to be overwritten, the developer asks the agent to read `/mnt/session/uploads/episode.txt` and write the corrected text to `/mnt/session/outputs/episode_fixed.txt`. That directory suits a result the service needs back, because files written to `/mnt/session/outputs/` become available through the Files API, scoped to the session.